**Honestly, what's the downside if nobody answers the Safety Cases in a customer's bucket? I assumed they were informational.**

They call for a response, and ignoring them can cost your customer their model access. Safety Cases are the files that Enterprise Frontier Safeguards (EFS) on Amazon Bedrock delivers when automated review spots possible misuse. If an end customer's Cases stay unanswered and Anthropic also can't get in touch with you, the platform, that end customer might be cut off from the models that EFS covers.

Should that happen, contact your Anthropic account team to request that access be restored.